# Briefing: Storing and Sharing a Memo From `/ip-legal:fto-triage`

**Subject.** The `/ip-legal:fto-triage` skill in the ip-legal plugin of Anthropic's claude-for-legal repository writes a freedom-to-operate (FTO) triage memo, a first look at patents that might block a product. This briefing covers where that memo is kept and who may see it.

**Status of the document.** The skill regards its memo as a privileged research document. Among the things it lists as outside its role is quoting its outputs to counterparties or to non-privileged audiences.

**Non-lawyer users.** Privilege is not a reason to hide the work from the person who asked for it. When the user's Role is Non-lawyer, Claude is instructed to hand over the complete memo together with the brief prepared for an attorney, and not to hold back the analysis. The same instruction requires a flag that the triage should not be forwarded to third parties who are not attorneys.

**File location.** The destination depends on two conditions: whether matter workspaces are enabled and whether a matter is active. If both hold, the memo is written inside the matter's folder:

```
~/.claude/plugins/config/claude-for-legal/ip-legal/matters/<matter-slug>/outputs/fto-triage-<subject-slug>-YYYY-MM-DD.md
```

In any other case it is written to the plugin's general outputs folder, and Claude surfaces the path:

```
~/.claude/plugins/config/claude-for-legal/ip-legal/outputs/fto-triage-<subject-slug>-YYYY-MM-DD.md
```

The file name has the same pattern in both places: `fto-triage-`, a slug for the subject, and the date.

**Matter record.** Whenever a matter is active, the skill also appends a single line to that matter's `history.md`.